**When the reply feeds a program**

A product-catalog importer needs each Claude API response in fixed fields. With free text, it may get an introductory sentence first, and it has to parse the rest. Enforcement removes both problems, and the feature that provides it is structured outputs. The importer should expect a slower response the first time a schema is used or after it is edited, because the schema has to compile. A long idle gap can bring that wait back, since the compiled form is cached only for a while after it was last used.